A listener class built on a Zoom Windows SDK interface such as `IMeetingServiceEvent` must implement every pure virtual method, meaning every method declared with `= 0`. If one is skipped, for example `onUserNetworkStatusChanged` or `onAppSignalPanelUpdated`, the compiler says that the pure virtual function "has no overrider" and will not create the object. The Zoom plugin for Claude documents this failure in "Common Build Errors and Solutions" under the code C2259, "cannot instantiate abstract class".